**Gluing tool arguments together with a `StringBuilder`**

*I've been doing .NET for years, and my habit with streaming APIs is to append every fragment to a `StringBuilder`. With Claude I plan to do that for the text and the tool arguments, then track the stop reason and token usage by hand. Any pitfalls?*

Skip that plan. The Claude API C# SDK builds the final `Message` for a streamed request, and that object carries the content, tool inputs, stop reason and usage. Read those values from it instead of reconstructing them from deltas, the incremental events of the stream.

```csharp
var message = await client.Messages.CreateStreaming(parameters).Aggregate();
```

If your code also reacts to events as they arrive, collect them with a `MessageContentAggregator` through `.CollectAsync(aggregator)` and call `aggregator.Message()` afterward. Use only one of the two approaches per stream, since each pass sends a new request.